**What comes back when a connector block succeeds?**

*Writing a parser for Set Connector Request Block. What's the 200 body?*

A successful call to `POST /v1/organizations/connector_request_blocks/{directory_connector_id}` returns a `BetaConnectorRequestBlock`, the object that stops members from asking for one directory connector. It has `type` set to `"connector_request_block"`, a `created_at` timestamp, and a nested `directory_connector` object with `id`, `description`, `directory_url`, `name`, `type` (`"directory_connector"`) and `url`. With placeholder values:

```json
{
  "created_at": "2019-12-27T18:11:19.117Z",
  "directory_connector": {
    "id": "id",
    "description": "description",
    "directory_url": "directory_url",
    "name": "name",
    "type": "directory_connector",
    "url": "url"
  },
  "type": "connector_request_block"
}
```

The endpoint belongs to the Claude API's Connectors API, which is in beta and available to Claude Enterprise organizations only.